**Forum answer: "How do I get Claude API spans to show up under my own PHP span?"**

> My PHP app already emits OpenTelemetry spans and has a tracer provider registered globally. I send events to a session through the Anthropic PHP SDK's beta sessions API. How do I make that call part of my trace?

Make the SDK call while one of your spans is active. A span is one timed unit of work in a trace, and `activate()` makes it the active one. With the call inside, you get three levels: your span contains the SDK span, and the SDK span contains the API span.

Here it is for a `user.message` event, where `$client` is your `Anthropic\Client` and `$session` is a session you already have:

```php
use OpenTelemetry\API\Globals;

$tracer = Globals::tracerProvider()->getTracer('my-service');
$span = $tracer->spanBuilder('summarize_issues')->startSpan();
$scope = $span->activate();

try {
    $client->beta->sessions->events->send(
        $session->id,
        events: [
            [
                'type' => 'user.message',
                'content' => [['type' => 'text', 'text' => 'Summarize the open issues']],
            ],
        ],
    );
} finally {
    $scope->detach();
    $span->end();
}
```

Three details to copy exactly:

1. Starting and activating are separate statements. `startSpan()` returns the span, and `activate()` returns a scope object that you keep in `$scope`.
2. Cleanup goes in `finally`, scope first and span second: `$scope->detach()`, then `$span->end()`.
3. The session ID is the first positional argument of `send()`, and the events follow as the named argument `events`. The event's `content` is a list holding a `text` block.

Living under `$client->beta` does not stop the sessions call from being wrapped this way.